**Q: Why so much fuss about gating `type`? It's only entering text, not running code.**

Text becomes code depending on which window has focus. On a desktop driven by the Anthropic Python SDK's computer toolset (beta class `BetaAbstractComputerToolset20260801`), anything the model types while a terminal, a run dialog or a launcher is focused runs as a command. On-screen content can also try to push the model into typing in the wrong window. Gate typing with `confirm`, the callback consulted before each call, which approves only by returning `True`. The toolset's constructor requires that callback while `type`, `key` or `hold_key` is enabled. Ask about clicks, scrolls and drags that carry `text` as well, since that value can press any key.